# Five misconceptions about Claude Tag Bundle repository lists

A Claude Tag Bundle gives Claude GitHub access in Slack through two lists, managed with the Claude Tag API (beta, Claude Enterprise organizations only). These beliefs lead to wrong updates.

**"An update appends what I send."** It replaces. Each list in the request overwrites the stored one, while a list left out of the request is untouched. To add `acme/web` beside `acme-labs/*` and `acme/api`, send `repositories=["acme-labs/*", "acme/api", "acme/web"]`.

**"A repository needs an entry in both lists to be readable and writable."** The `repositories` list grants write access, which already includes reading. The `read_only_repositories` list grants reading alone, and the two can't overlap.

**"`acme-labs/*` means the repositories that existed when I wrote it."** An `owner/*` entry covers everything that Claude's GitHub App reaches in that GitHub organization, including repositories it reaches later. Swapping the wildcard for named repositories ends that later coverage. The swap also counts as adding them, which organizations with restricted changes can't do.

**"A name in my saved list always points to the same repository."** After a rename, a different repository may take the former name, and sending that name can grant access to it. Update saved names from a fresh read before each update.

**"Read-only in this Bundle means Claude can't write."** Moving `acme/api` to read-only takes one request with both lists, such as `repositories=["acme-labs/*", "acme/web"], read_only_repositories=["acme/api", "acme/docs"]`, plus replacing any `owner/*` entry that covers the repository being moved. Even then, Claude can write to it in any channel where another Bundle grants write access.